**Decision guide: matching a news requirement to the MT Newswires plugin**

A team that wants financial news inside Claude can check its requirements against what the MT Newswires listing in the Claude marketplace states. The news is delivered by the company's MCP server. The answers on coverage, timing, format and origin are claims made in the listing.

**Which markets does the team follow?** The listing says that coverage spans equities, fixed income, commodities, FX (foreign exchange) and macroeconomics. A team watching any of those five areas falls within the stated scope.

**How quickly must news arrive?** Delivery is described as real-time and low-latency.

**Will software consume the news?** MT Newswires says that its output is machine-readable and structured, and it names three kinds of systems into which the news integrates: AI, trading and analytics. It also calls the intelligence scalable and event-driven.

**Who produces the reporting?** The server's news comes from the MT Newswires global newsroom. By the company's account, leading banks, brokerages and data providers trust that newsroom.

**What tools come with the plugin?** Seven are listed: `search_news`, `search_news_by_metacode`, `list_metacodes`, `fetch_news_by_security`, `fetch_news_batch`, `format_news` and `onboarding`.

A team whose markets, timing needs and systems match these descriptions can use the "Add to Claude" link on the MT Newswires listing.